Before citing any statistic, a newspaper's health reporter needs to tell his editor which institution stands behind it. He has come across a plugin in the Claude marketplace that offers vaccination and disease figures, and his first question is where the datasets come from. The plugin is PopHIVE Public Health Data, and its listing names the origin: it says the plugin provides "comprehensive access to PopHIVE's public health datasets from Yale School of Public Health." The reporter can therefore tell his editor that, according to the listing, the datasets are PopHIVE's and come from Yale School of Public Health. The word "comprehensive" is the listing's own description, so in a story he would attribute it to the listing.